**Review: a morning brief request in Claude Tag**

Marco asked a colleague to look over the message he planned to send Claude in a Claude Tag direct message (DM). His goal was a morning brief, which is a routine, or scheduled piece of work. His draft:

```
Send me a morning brief.
```

**Comment 1: connect first if asked.** On opening the DM and saying hello, you may be asked to connect your Claude account. Follow that prompt before going further.

**Comment 2: no channels or people are named.** From a DM, Claude searches a public channel in the workspace when you name it, and you stay caught up without posting there. Tell it which channels hold your work and whose messages matter most. If you are not sure which to list, send this and work from the channels Claude proposes:

```
@Claude search the workspace and tell me what you find about me, my work and my priorities, then propose the channels you should watch for me.
```

**Comment 3: the request lacks its three parts.** One message should state when the brief arrives, what to watch, and what to bring back. For example:

```
Every weekday at 8am, check #sales-requests and bring back the questions that are waiting on me.
```

**Marco's question: does the list of people I prioritize become part of what Claude shares with the workspace?** No. What Claude learns in a DM stays in that DM and is never added to the notes it shares across the workspace. Only you have access to Claude's memory from your DM.